**Do I need to provision a bucket or staff reviewers for end customers who fail the EFS eligibility check on Amazon Bedrock?**

For those customers, Amazon fills both roles. When an end customer isn't eligible for Enterprise Frontier Safeguards (EFS), their data is kept in Amazon's storage, and Amazon is the one that reviews Safety Cases. The decision about who holds an S3 bucket and KMS key applies to eligible end customers, where the holder is either your platform or the customer, and that holder takes on the reviews. An ineligible customer's data goes to neither your bucket nor theirs, and EFS shouldn't be on for their traffic.